Which name tells Anthropic that this caller is the right one? A developer of a wedding-planning app's vendor-matching worker tries the pod name, then the image name, while drafting the access rule.

Under Workload Identity Federation for the Claude API, a federation rule matches the workload's SPIFFE ID, a stable identity URI of the form `spiffe://<trust-domain>/<path>`. That ID is what the rule's `subject_prefix` uses:

```text
spiffe://prod.example.com/ns/inference/sa/worker
```

The ID comes from a SPIRE registration entry, which maps runtime selectors, such as a Kubernetes namespace and service account, to a SPIFFE ID. Each workload that calls the Claude API needs one. If the vendor-matching worker is already registered, the developer notes its existing SPIFFE ID and uses it in the rule. If it is not, the developer registers it first, for example with `spire-server entry create`.